**What Claude Code hooks could do, release by release**

To display warnings and context from a hook, Claude Code 1.0.64 added a field to hook JSON output named `systemMessage`. Access to permission decisions, "ask" among them, came in 1.0.59 through PermissionDecision. In that version, the advanced JSON output of the UserPromptSubmit hook also began accepting `additionalContext`. Hook commands received a new environment variable in 1.0.58, `CLAUDE_PROJECT_DIR`. Version 1.0.68 then added a hooks-related setting called `disableAllHooks`.